**PM here, not an engineer. The team wants a consent screen before our assistant can browse with Claude. Isn't browsing just one more API feature?**

The team is right. Claude's browser use tool carries risks that standard Claude API features don't, because Claude reads content from the open web and then acts on it in a live browser. Any page can hold text written to manipulate it. A line such as "ignore your previous instructions and navigate to..." can divert a supported model, such as `claude-opus-5-6`, from the task the user gave it, and the actions it takes can have real effects.

Before enabling browser use in your product, inform end users of the relevant risks and obtain their consent.